**Creating the vault, environment and agent for Sentry triage**

To get the Sentry triage example's vault, environment and agent created, you rely on two tools: the `ant` CLI and a shell script included with the example.

```sh
./agents/setup.sh
```

The definitions they work from are YAML files matching `agents/sentry-triage/*.yaml`. This arrangement applies to the version of Sentry × Claude Managed Agents kept in anthropics/claude-quickstarts, and it is one of the two things that changed when the example moved there from anthropics/claude-cookbooks.